`RegisterKey`, `UpdateSkill` and `AddTelemetryDestinationWorkspace` authorize `POST` routes that add something on Claude Platform on AWS, yet none of these `aws-external-anthropic` IAM actions starts with `Create`. `RegisterKey` maps to `POST /v1/organizations/external_keys`. `UpdateSkill` maps to `POST /v1/skills/{id}/versions`, which adds a skill version. `AddTelemetryDestinationWorkspace` maps to `POST /v1/organizations/telemetry_destinations/{id}/workspaces/{workspace_id}`, and it applies only on a destination whose **Workspaces** option is **Selected**.